**Q: 400 on DELETE for a plugin that syncs from our repo. Why?**

The Plugins API's Delete Plugin endpoint, `DELETE /v1/organizations/plugins/{plugin_id}`, deletes only Plugins that sit in a `manual` marketplace. A Plugin synchronized from a repository cannot be deleted this way, and the attempt returns HTTP 400. To get rid of it, remove the Plugin from the repository itself.

So a Claude Enterprise organization has two removal routes, chosen by where the Plugin comes from: the endpoint for a `manual` marketplace, and the repository for a synchronized one. A 400 can have other causes too, such as the `cmek_key_disabled` code in `error.details.error_code`, but for a repository-synchronized Plugin the fix is in the repository.